Hillclimbing describes what Claude API cost optimization turns into after a project has an eval, that is, a check of the quality of its model calls. The loop has three moves. The developer makes one change, tests that change against the eval, and then either keeps it or reverts it. Changes go in one at a time, and the approach depends on the eval being in place.